A client with a callback endpoint will usually find its SDK choosing signed POSTs to that endpoint ahead of a held-open stream, and a held-open stream ahead of repeated requests. If that doesn't suit a particular subscription, the client can pick another listed mode for it. In the terms of the MCP Events extension (Beta), the typical ranking is webhook, then push, then poll.